MagicSchool's Individual Education Plan (IEP) generator drafts comprehensive plans based on teacher observations while protecting student privacy. It is one of the tools on MagicSchool, the K-12 AI copilot for educators and students profiled in an Anthropic customer case study. Founder Adeel Khan gives an example of the privacy protection: "If you accidentally include the student's name, the AI removes it in the background."